The cost total in a ferry booking service's test script crashes on a `None`. The developer's ticket sorter returns nothing at all whenever Claude declines a passenger message, on the assumption that a declined call has no cost worth adding up.

That assumption fails on the Claude API, where some refusals are billed. A refusal is a response whose `stop_reason` is `"refusal"`. Anthropic's ticket routing evaluation function, written with the Python SDK and calling `claude-haiku-5-5`, reads `message.usage` first and checks the stop reason second. `usage` holds the call's input and output token counts. A declined ticket then returns an empty summary, an empty intent and `False` for correctness, along with the usage needed to calculate its cost.

```python
message = client.messages.create(
    model="claude-haiku-5-5",
    max_tokens=2048,
    output_config={"effort": "low"},
    messages=[{"role": "user", "content": classification_prompt}],
)
usage = message.usage
if message.stop_reason == "refusal":
    return "", "", False, usage
```